Organizing a Titan business mailbox with Claude can involve making new folders, making new labels and setting up mail filter rules. The tools named for folders and labels in this group are `createFolder` and `createLabel`, while the tools with rules in their names are `createRule`, `getRules` and `getRecurringRules`. Each of the five is listed under Titan Email, a plugin in the Claude marketplace.